`message.content` holds the blocks of a Claude API reply in the Anthropic Rust SDK (beta). Looping over it by reference and matching `ContentBlock` variants exposes content that `message.text()`, which returns the reply's text, does not cover:

```rust
for block in &message.content {
    match block {
        ContentBlock::Thinking(block) => println!("Thinking: {}", block.thinking),
        ContentBlock::Text(block) => println!("{}", block.text),
        _ => {}
    }
}
```

The `_ => {}` arm ignores every other variant.